After a year of smooth results with simple automation, a program director at an asset manager is ready to give AI harder work. He asks whether the checks from the early projects can now be relaxed.

Anthropic's October 30, 2025 article "Building AI agents for financial services" says that observability and human-in-the-loop mechanisms, the means of watching an agent and keeping people involved, become even more critical as complexity increases. It lists four needs. Comprehensive audit trails should track every agent decision and data source used, enabling review and regulatory compliance. Real-time monitoring should detect edge cases or uncertain scenarios that require human judgment. Escalation protocols should automatically route complex cases to appropriate specialists based on clear criteria. Performance metrics should measure business outcomes and workflow integration success as well as technical accuracy.